Verification through one of Anthropic's verification programs, for example the Cyber Verification Program, is what gives an organization access to Claude Mythos 5.2 (`claude-mythos-5-2`). An organization without that verification loses no capability on the Claude API, because the same capabilities come in a model that all Claude API customers can use. That model is Claude Fable 5.2, with the ID `claude-fable-5-2`.